# Decision guide: tuning how a Claude Code subagent runs

Five optional fields in a Claude Code subagent file's YAML frontmatter govern the model, its effort and the length of a run. Pick by the need.

**You want a particular model.** Set `model` to `sonnet`, `opus`, `haiku`, `fable`, a full ID such as `claude-opus-5-5`, or `inherit`. Without the field, Claude Code falls back on the subagent model order, its precedence list of model sources.

**You want more or less effort than the session uses.** Set `effort` to `low`, `medium`, `high`, `xhigh` or `max`; which levels exist depends on the model. It applies when the agent runs as a subagent and beats the session's level, but the `CLAUDE_CODE_EFFORT_LEVEL` environment variable still wins over it.

**You want a ceiling on the run.** `maxTurns` is the number of agentic turns allowed before the subagent stops. At the limit, the output comes back marked as partial (the marking needs v2.1.246 or later), and Claude can resume the subagent.

**You want a smaller auto-compact window for this subagent alone.** `autoCompactWindow` lowers it to a token count of `100000` or more, on v2.1.296 or later.

**You want to choose the prompt cache lifetime.** On v2.1.248 or later, nest `cacheTtl` under `experimental`, never at the top level, with `5m` or `1h`. Other values are disregarded, as is `1h` while your Claude subscription is on usage credits. Claude Code reads this field from subagent files only.

```yaml
---
name: repo-auditor
description: Audits a large repository and reports what it finds
model: opus
effort: high
maxTurns: 40
autoCompactWindow: 100000
experimental:
  cacheTtl: 5m
---
```